`client.messages.count_tokens()` can act as a gate in front of `client.messages.create()` in the Claude API. This Python code sets a limit of 200,000 input tokens, counts the request for Claude Opus 5.5, and sends it only if the count doesn't exceed the limit:

```python
MAX_INPUT_TOKENS = 200_000  # your limit

# messages is the request to summarize the user's PDF
count = client.messages.count_tokens(model="claude-opus-5-5", messages=messages)

if count.input_tokens > MAX_INPUT_TOKENS:
    print("This file is too long. Try a shorter one.")
else:
    response = client.messages.create(
        model="claude-opus-5-5", max_tokens=4096, messages=messages
    )
```

Both calls use the same `model` and `messages`. The limit is a value you choose.